**Updating a `multiagent_20261001` configuration (Claude Managed Agents, beta)**

A `multiagent_20261001` configuration sent in an update is merged into the stored one, level by level, provided that the agent's stored `multiagent` has that same type. Keys that the update omits keep their stored values. An object whose `type` differs from the stored one replaces the stored object, and the keys it omits take their defaults. A `predefined_agents` list replaces the stored list. Each object sent needs its `type` and an enabled `advisor` needs its `model`, while other validation applies to the merged result. This update leaves `advisor` and `subagents` as stored:

```json
{"multiagent": {"type": "multiagent_20261001", "workflows": {"type": "disabled"}}}
```